**Q: How do I get the workshop SRE agent to say how sure it is?**

Add a confidence calibration instruction to its system prompt. The SRE agent breakout of Anthropic's `agent-sdk-workshop` suggests this line:

```text
State confidence as high/medium/low and say what evidence would change your mind.
```

The instruction asks for two things. The agent labels its confidence on a three-level scale of high, medium or low, and it names the evidence that would make it revise its view. This is one of several suggested prompt experiments for the mock checkout incident, which is designed to be solvable and tests whether the agent commits to a conclusion or hedges.